**The profile reads `active`, yet Google Cloud still rejected the call with `storage_not_approved`. How can both be true?**

A propagation delay can explain it. When you use Enterprise Frontier Safeguards (EFS, in beta) on Claude Models on Google Cloud (Google managed), a newly created user profile may need a minute or more before it reaches Google Cloud. If this one is brand new, wait a little and send the request again.

Also inspect the request. The check that `storage_not_approved` calls for is whether the request names an active profile, so confirm that the `anthropic-user-profile-id` header (`user_profile_id` in the Python SDK) carries the same `uprof_` ID you retrieved.